**How do I actually switch on the thing that explains why Claude's prompt cache missed? Is it a setting somewhere?**

The feature is called cache diagnostics, and you opt in per request by adding a `diagnostics` object to your `/v1/messages` call. The Messages API offers it for all models on two platforms: the Claude API and Claude Models on Google Cloud (Anthropic managed). On the first turn, set `previous_message_id` to null. On later turns, pass the `id` of the previous response so the API can compare the two requests. In the Python SDK, a first turn looks like this:

```python
client = anthropic.Anthropic()

response = client.beta.messages.create(
    model="claude-opus-5-6",
    max_tokens=1024,
    cache_control={"type": "ephemeral"},
    system="You are an AI assistant analyzing a large document. <document>...</document>",
    messages=[{"role": "user", "content": "Summarize section 1."}],
    diagnostics={"previous_message_id": None},
)
```

Include the object on every turn, because the API stores a fingerprint for later comparison only when a request carries it.